The complaint link in the Claude Help Center article "Report a Concern: Australian DIS Standard compliance" lets users complain to Anthropic about harmful material or about other aspects of the online safety standards. DIS Standard in that title means Digital Industry Standard. The link is offered in addition to the "thumbs down" button, which begins a report on a Claude response.